**Q: New admin here! A few people on my team want to hook up their own connectors in Claude Desktop. We use Claude for Government. Can I allow that for only some of them?**

You can set it for a group. Claude for Government release 2026.09.22.1 added the **Let members add their own connectors** setting under Config > Integrations. It was added at three levels: tenant, organization, and group. The setting is off by default, so an admin has to turn it on. Once it is on, members can add connectors of their own in Claude Desktop. For a subset of people, use the group level instead of turning it on for the whole organization or tenant.